**If I block Code Mode for our organization today, do people who are mid-session get kicked out immediately? And what happens to their saved sessions?**

Nobody is cut off on the spot. After you set `CLAUDE_CODE_EXPERIMENTAL_CODE_MODE` to `0` in managed settings, anyone already working in a Code Mode session remains in it until they exit or restart Claude Code. From then on, their sessions start without Code Mode, the experimental feature in which Claude writes JavaScript to make several tool calls in one step.

Their earlier Code Mode sessions become unavailable for resuming as long as the `0` stays in place. That follows from how resuming works: Claude Code refuses to resume a Code Mode session when Code Mode is off.